To compare grocery prices faster, a developer wrote code that chops a shopper's question into one request per supermarket and sends each to Claude separately. The splitter is fragile and breaks on unusual phrasing.

Parallel tool use in the Claude API makes it unnecessary. A single response can contain several `tool_use` blocks, and Claude 4 and later models make parallel tool calls by default when a request benefits from multiple tools. The developer can send the whole question once, run the price lookups, and return all `tool_result` blocks together in the next user message.

If the calls arrive together less often than wanted, targeted prompting raises the likelihood on any Claude model. The instruction has two possible homes. A system prompt can tell Claude to invoke all relevant tools simultaneously for independent operations. An individual user message can also encourage it, for example by asking for the supermarkets to be checked at the same time.